Backbone generation is step 1 of binder-gauntlet, the binder design workflow in Anthropic's `life-sciences` repository, and it runs on the GPU. It takes `target/`, the site residues and a length range, calls the generator's own command line as `TOOLS.md` gives it, and writes into `backbones/<batch>/`. The output is one model per candidate backbone in complex with the target. A batch of 50–200 typically takes minutes to tens of minutes, with memory well inside a 40 GB card at these sizes.